`/material-contract-schedule` is the command that invokes the material-contract-schedule skill in the corporate-legal plugin of Anthropic's claude-for-legal repository. Its argument is either a path to the purchase agreement or the pasted Material Contract definition, as the skill's hint shows:

```
argument-hint: "[purchase agreement path, or paste the Material Contract definition]"
```

The skill is meant for drafting disclosure schedules and for requests such as "build the contracts schedule", "disclosure schedule", "schedule 3.X" or "material contracts list".